A company with several Claude organizations doesn't have to accept the Platform Zero Data Retention terms in each one, provided they are linked in the Verification Portal. One acceptance, made in an organization on the Claude API, is enough. HIPAA-ready organizations fall outside it, and so does any organization that lacks the right setting. For organizations on cloud platforms, the Anthropic account team is who to ask to verify that setting, which is named **Customer use**.